Aiko, a Windows administrator at a university, pushed different Claude Desktop settings to lecturers and to office staff, yet everyone ends up with identical behavior. An older computer-wide policy is still on the machines.

On Windows, Claude Desktop ignores user policy (`HKCU`) when machine policy (`HKLM`) is present. To vary configuration per user group, she delivers every profile through user policy and keeps this registry location empty:

```
HKLM\SOFTWARE\Policies\Claude
```

The other option is to serve per-user configuration from a bootstrap server.

If she delivers an exported `.reg` file through user policy, she checks it first. The registry path in the file must start with `HKEY_CURRENT_USER`, not `HKEY_LOCAL_MACHINE`.